Filling out a PDF form can be done with either pdf-lib, a JavaScript library, or pypdf, a Python library, according to the pdf skill in Anthropic's anthropics/skills repository. SKILL.md, the skill's main guide, gives no form-filling code of its own. Claude is directed instead to read a separate file and follow its instructions, and that file is FORMS.md.